# Troubleshooting: a shell prefix wrapper reused as a Claude Code process launcher

**Situation.** Your team has a working wrapper script for `CLAUDE_CODE_SHELL_PREFIX`. Someone set `CLAUDE_CODE_PROCESS_WRAPPER` to the same script so that Claude Code's background service and agent view sessions would start through it, and the script doesn't work in that role.

**Cause.** The script was written for another calling convention. `CLAUDE_CODE_SHELL_PREFIX` applies to shell commands that Claude runs for you in Claude Code, including hooks, Bash tool calls and the start commands of stdio MCP servers. Each of those reaches the wrapper as one shell-quoted string in `$1`, and the wrapper re-evaluates that string. A process launcher gets the Claude Code command split over separate argv tokens, so `$1` no longer holds the whole command. The mismatch runs both ways: a launcher built for `CLAUDE_CODE_PROCESS_WRAPPER` doesn't work as a shell prefix wrapper either.

**Diagnose.** Look at the launch command Claude Code resolved from the wrapper value. The Self-exec entry of `/status` shows it inside a session and warns if the running background service doesn't match. `claude daemon status` reports the same from the shell, and it keeps doing so after you unset the variable, when `/status` no longer shows the entry.

**Fix.**

1. Leave the existing script on `CLAUDE_CODE_SHELL_PREFIX`.
2. Write a separate launcher that ends with `exec "$@"`, and set `CLAUDE_CODE_PROCESS_WRAPPER` to its absolute path.
3. Run `claude daemon stop --any`, restart open `claude` sessions, and check `/status` again.

`CLAUDE_CODE_PROCESS_WRAPPER` requires Claude Code v2.1.208 or later and is ignored on Windows.